Some practices in the Model Context Protocol (MCP) are recommended conventions, comparable to pagination or error-message conventions, which a specification can document without implementing. Passing a server-issued identifier between tool calls falls in that category: it is a tool-design pattern known as explicit state handles. The proposal describing it, SEP-2567 (created 2026-03-11), has just one normative element, which is taking sessions out of MCP. That list endpoints no longer depend on a session is a result of the removal, and handles are advice for servers that still need cross-call state.